**`mcp-webhook-events`**

`mcp-webhook-events` is a server-side implementation of the Model Context Protocol (MCP) Events extension, listed in SEP-3415, the proposal created 2026-10-05. It is built on top of the official MCP Python SDK and does not fork it. The project adds `events/list`, which lists a server's event types, and `events/subscribe`, which registers a webhook callback URL. It also adds signed webhook delivery.